"Ask before acting" is the Claude Cowork mode to stay in for any work that sends, posts or shares. When a confirmation prompt appears, the user should read it before approving, because the dialog exists for actions that matter. Failed safeguards aren't the cause of most mistakes. The more common cause is a person clicking through a confirmation for an action that wasn't quite the one they intended.